A senior paralegal at a small firm spends his afternoons marking up edits, pulling key terms out of leases and checking one draft against another. Before he suggests any new tool to the partners, he wants to watch it do those exact jobs on actual legal paperwork.

The "Claude for Legal teams" webinar from Anthropic includes a hands-on demo of Claude Cowork working through real legal documents. Four tasks appear in the demo: redlining, extraction, comparison and drafting. Redlining means marking proposed changes in a document, and extraction means pulling specific information out of it. His daily markup, term-pulling and draft-checking match three of those tasks, so the demo gives him something concrete to judge. Because the webinar is available on demand, he can watch it at https://claude.com/resources/webinars/claude-for-legal-teams when his schedule allows.